On joining a bank with more engineers than bankers, a new hire might ask who will do the research, build the buyer lists and draft the decks on her deals.

At OffDeal, an AI-native investment bank, the answer is Archie, the firm's Claude-powered agent built on the Claude Agent SDK. Ori Eldarov, CEO and founder of OffDeal, described it this way in Anthropic's OffDeal case study: "Effectively, Archie is your deal team. You basically get the hive mind of the firm available to you."

The case study shows how that works. Archie is connected to more than 20 data sources and uses "skills", self-contained instructions that it can combine and apply flexibly. One banker built a presentation skill covering the firm's design system and 20 slide templates, and Eldarov said every banker on the team can use it.